Checking the JWT payload and generating a fresh token is the remedy that the Zoom plugin's Video SDK session-join example for Linux, in Anthropic's knowledge-work-plugins repository, prescribes when its bot cannot get into a session. Four problems are listed as causes: an expired token, wrong SDK credentials, an invalid JWT token, and a session name that differs from the one in the `tpc` claim. The example's Python token generator fills that claim with this line:

```python
"tpc": session_name,
```

Each of the four can produce the error "Failed to join session".